**Q: Why is the Claude for Manufacturing morning report reply so short when quotes come out in full?**

Reports are an exception in the plugin's shared reply rules. The morning report, the Operations page and the supplier bid comparison are read on a page, not in the chat. When the run wrote the full page somewhere the person can open, the reply is a summary of about 150 words. That condition is met if a publish returned the page's URL, or if the page was saved as an HTML file that the reply names. The hard limit is 200 words, counted before sending. When nothing could be written, meaning no file writer and no publish, the skill is told to print the page in the reply in full.